A community operations lead spends her week reading user feedback and revising moderation rules. She wonders whether any company uses an AI assistant for that sort of non-engineering work.

Midjourney does, according to Caleb Kruse, its Chief of Staff, quoted in Anthropic's Claude Enterprise announcement of September 10, 2024. Kruse said: "Claude has been an incredible virtual collaborator for Midjourney. We use Claude for everything from summarizing research papers, to doing Q&A with user feedback notes, to iterating on our moderation policies." Two of those three uses match her tasks: asking questions of user feedback notes and revising moderation policies. Kruse added that Midjourney was excited to keep working alongside Claude as it grows and explores new domains.